**Q: Why did my `RequestOptions` code stop working between 0.2.0 and 0.3.0 of the Anthropic PHP SDK?**

The way `RequestOptions` is constructed changed. Version 0.3.0 of the Anthropic PHP SDK (anthropic-sdk-php), released on 2025-09-02, switched to using builders for `RequestOptions`, and this was the one breaking change listed for that release. Code written for 0.2.0 needs to be updated to the builder approach.

Besides that change, 0.3.0 delivered two features. The client gained support for the code-execution-2025-08-26 tool, and streams and pages were exposed in the public namespace.